**Decision record: always send an explicit `thinking` object**

*Context.* Our TypeScript backend calls the Claude API with several models. The `thinking` request field controls how a model reasons before it answers, and its correct value depends on the model:

- Fable and Mythos 5/5.1/5.2, Opus 4.6 and later, and Sonnet 4.6 and later use `thinking: {type: "adaptive"}`.
- Older models use a token budget: `thinking: {type: "enabled", budget_tokens: N}`.

*Option A: omit the field.* On Opus 5+ and Sonnet 5+, a request with no `thinking` still gets adaptive thinking. That default is tied to those model families, so it cannot serve as our rule for Opus 4.6 or Sonnet 4.6. Omitting the field also leaves nowhere to set `display`.

*Option B: one global switch for off, budget or adaptive.* Claude Opus 5.6, Claude Sonnet 5.6 and Claude Opus 5.5 take adaptive only. Both `disabled` and `budget_tokens` produce a 400 on them, so two of the three switch positions would break those models.

*Option C: store a `thinking` value next to each model ID.* Newer models get the adaptive object and older ones get a budget.

*Decision.* We chose option C. The standard request for our main model, which streams thinking summaries along with the answer, is:

```typescript
const stream = client.messages.stream({
  model: "claude-opus-5-6",
  max_tokens: 64000,
  thinking: { type: "adaptive", display: "summarized" },
  messages: [{ role: "user", content: "Analyze this problem" }],
});
```

*Consequences.* A model ID and its `thinking` value change in the same commit. Features that show reasoning include `display: "summarized"`, since thinking text on Claude Opus 5.6 is empty without it.